Claude Opus 4.8, Claude Opus 4.7 and Claude Sonnet 4.6 are the Claude 4-series models supported for dreams in Claude Managed Agents. Their model IDs are `claude-opus-4-8`, `claude-opus-4-7` and `claude-sonnet-4-6`. Dreams, a research preview on the Claude API, are asynchronous jobs in which the selected model reviews past sessions and an existing memory store and writes a new, reorganized store.